Heavy load on Anthropic's service can block a Claude API call for a while even though the caller has a valid key and a valid payload. This differs from exceeding your own per-minute rate limits, which yields a 429. When the API as a whole is under high demand or has hit service capacity, the response carries status 529 and the error type `overloaded_error`. The condition is temporary, so trying again after a growing delay is the appropriate reaction.